When someone asks a Claude model about recent news and gets an inaccurate answer, one possible reason is that the event happened after the model's training data ended. Claude Opus 4.8 was trained on data up until January 2026, so a question about March 2026 falls outside that range, and the model may not be aware of what occurred. The date that marks this boundary is the model's knowledge cutoff, and each Claude model has its own.